**Remote MCP servers on the Claude API**

A remote MCP server is a service that a company deploys so that its tools can be reached through the MCP protocol. Several companies have already deployed such servers, and developers on Claude Platform can connect Claude to them through the Anthropic MCP connector API.

Three parties are involved, and each has a distinct role:

- **The company that deploys the server** puts a service or a set of tools within remote reach.
- **The MCP connector** is the part of the Claude API that lets Claude use those third-party servers.
- **The developer** picks a server and connects to it.

The benefit is a wider range of capabilities. Because a server gives remote access to various services and tools over MCP, both the developer who builds an application and the end users of that application have more available to them than before.

A newcomer might expect tools that arrive this way to obey special rules about when Claude calls them. They do not. After the connection is made, a remote MCP tool is triggered in the same way as any other tool that Claude has available. What a developer already understands about when Claude reaches for a tool carries over to tools supplied by a remote MCP server, so the new material to learn is how to choose a server and how to connect to it.